**`landscape` entries in asset-comps findings**

`landscape` is a list inside `findings.json`, the research file of the asset-comps skill in Anthropic's anthropics/life-sciences repository. Every entry states one claim under one of four topics ("soc" stands for standard of care) and backs it with a URL, a source type and a verbatim quote.

```json
{
  "topic": "[soc_outcomes|unmet_need|combinations|failure_reason]",
  "claim": "[finding]",
  "source_url": "[URL]",
  "source_type": "[type]",
  "quote": "[verbatim]"
}
```